**Eighteen models, the widest choice**

Eighteen models make up the longest list of any platform for summarizing a conversation without stopping it. Running from Haiku upward, they are Claude Haiku 5.5; Sonnet 4.6, 5, 5.5 and 5.6; Opus 4.6, 4.7, 4.8, 5, 5.5 and 5.6; Fable 5, 5.1 and 5.2; Mythos 5, 5.1 and 5.2; and Mythos Preview, which appears for this feature nowhere else. That list belongs to the Claude API, and the beta feature it covers is background compaction.